**Q: I ran the MCP Inspector's hosting checks on my Server Card URL and nearly everything was skipped. Why?**

Look at the first check of the **Document** group, Reachable, which expects a 2xx response to a plain `GET`. A `400`, `404`, `405`, `406` or `410` means that no card is offered, and the rest of the checks are skipped.

The group's other three checks are Schema, Media type and HTTPS. All belong to the **Server Card Hosting Checks** report in the web client (Inspector 2.21.0 and later), which tests how a Server Card, the JSON description of a remote MCP server, is served. If you started from the import dialog's **Check**, note that it tests a URL exactly as given, so enter the card's URL, not the MCP server's.